**Q: `PreToolUse` vs. `PostToolUse` in the Claude Agent SDK: what's the difference in timing?**

Both are hook events, and a hook's event determines when its callback function runs. `PreToolUse` runs before a tool call. `PostToolUse` runs after a tool call succeeds, so it is tied to success rather than to every attempted call. Pick between them by what your code has to do. To stop a Write call from touching a `.env` file, register on `PreToolUse`, since the call hasn't executed yet and can be denied. To log a file change once the tool has made it, register on `PostToolUse`. The Python and TypeScript versions of the Claude Agent SDK both support these two events.